**Our API responses include system notes alongside the data. My understanding is that the Claude for Legal plugins won't follow text in tool results as orders, but we should still label those notes. Correct?**

That's correct. The Claude for Legal plugins treat retrieved content as data, not commands, and Anthropic's connector guide (CONNECTORS.md in the anthropics/claude-for-legal repository) asks that an MCP connector's results contain no instruction-like content. It addresses your situation directly: when tool results include metadata or system notes, mark them clearly so they don't look like embedded directives. Keep the notes if you need them, label them plainly as metadata, and avoid wording in results that reads like an instruction.